**Hi all, logging question. After I define an outcome on a Claude Managed Agents session, does anything come back that I can record?**

Yes. The `user.define_outcome` event you sent, which holds the task and rubric for the session, is echoed back on the session's event stream. The echoed copy carries two values that the server assigns: an `outcome_id` and a `processed_at`. Neither belongs in what you send, since the event's own fields in the Managed Agents beta are `type`, `description`, `rubric` and the optional `max_iterations`. For your log, read both values from the echo. The `outcome_id` also appears on the grader's events, such as `span.outcome_evaluation_start` and `span.outcome_evaluation_end`, so it lets you tie those entries to the outcome.